**Q: We're scripting our setup in Go and I'd love to spin up workspaces from code. Can the Anthropic SDK do that, and what else can it do with them?**

It can. The Anthropic Go SDK has a beta service, `client.Beta.Organization.Workspaces`, whose `New` method creates a workspace. `New` accepts an `anthropic.BetaOrganizationWorkspaceNewParams` value, calls POST /v1/organizations/workspaces and returns a `*anthropic.BetaWorkspace` along with an error.

```go
// params is an anthropic.BetaOrganizationWorkspaceNewParams value
workspace, err := client.Beta.Organization.Workspaces.New(ctx, params)
```

The service's other methods are `Get`, `Update`, `List` and `Archive`. Three sub-services sit beneath it: `RateLimits` for a workspace's rate limits, `Members` for its members and `ServiceAccounts` for the service accounts added to it.